# How to prepare Claude Desktop imports and Cowork for a move

These steps apply to the managed configuration of Claude Desktop.

**1. Know what the automatic import carries.** Claude Desktop v2.31226.0 (2026-10-08) extended `claudeAiImport.automatic3pImport` to bring over, in addition:

- Cowork artifacts, projects, memory and global instructions
- scheduled tasks from Cowork and Code
- uploaded plugins, unless `userPluginUploadsEnabled` is off
- saved skills, unless `skillCreationEnabled` is off
- optional plugins a user had on, from the organization's plugins directory or from a marketplace served from its gateway's or bootstrap server's own address

Computers that had already moved under an earlier release received the wider import too.

**2. Decide which organizations users may import history from.** Set `allowedOrganizationUuids` in `claudeAiImport`, added in v2.26454.0 (2026-10-06), to a list of Claude.ai organization IDs. Users can then import only by signing in to Claude.ai, and only from an organization on the list. Personal accounts and unlisted organizations are refused, and importing from a file or from earlier sessions on the computer is switched off.

**3. Note what the list leaves alone.** It enables nothing by itself, and it has no effect on `automatic3pImport`, so step 1 proceeds regardless. Releases before v2.26454.0 ignore it and still allow what they allowed before.

**4. Check when Cowork's workspace arrives.** In v2.26454.0, `disableAutoUpdates` also took on the timing of that download. The workspace is fetched in the background rather than at the first task, except when the key is `true`.